The usage-limit options menu in Claude Code is where you start a wait for a claude.ai limit reset by hand. When Claude Code doesn't start the wait itself (for example, with a reset over 24 hours away) or automatic continue is off, it opens this menu once per reset window when you hit a limit at your own terminal. Pick the row that starts **Wait here, then continue automatically**. In a Remote Control or agent team teammate session, a person at that terminal has to run `/rate-limit-options` to open it. The wait requires v2.1.234 or later.